**New here. What does a listener file in the Agent SDK email-agent demo need to export, and is there an example to copy?**

A listener in the email-agent demo (`anthropics/claude-agent-sdk-demos`) is a TypeScript file that exports an async function named `handler`. It receives the email and a `ListenerContext`, the object that carries the email operations. The Finance Email Labeler at `agent/custom_scripts/listeners/finance-email-labeler.ts` is the worked example:

```typescript
export async function handler(email: Email, context: ListenerContext) {
  const hasFinanceKeywords = checkKeywords(email);
  if (hasFinanceKeywords) {
    await context.addLabel(email.messageId, "Finance");
  }
}
```

That example uses `email.messageId` to identify the message when labeling it. Its AI-powered option also reads `email.from`, `email.subject` and `email.body` to build the prompt for a Claude subagent.